**Test plan for a consumer of workflow run events**

Scope: a service that reads the session stream of Claude Managed Agents (beta) and tracks workflow runs. These events exist for sessions whose agent has dynamic workflows enabled. Each case feeds the service a sequence that the platform can produce.

| Case | Input | Expected behavior |
| --- | --- | --- |
| Slow start | A long delay between `workflow_run.created` and `workflow_run.status_running` | No failure is reported, since a run can start a while after its creation. |
| Idle first | `workflow_run.status_idle` before any running event | The run is shown as paused. |
| Budget round trip | Running, idle, running | The second running event counts as a resume of the same run. |
| Silent pause | An interrupt with no `workflow_run.status_idle` | The service doesn't block on the idle event, which might never be sent. |
| Silent resume | A resume after an interrupt with no `workflow_run.status_running` | The service doesn't block on the running event either. |
| Ordinary end | `workflow_run.status_ended` | The service reads `type` inside `result` to learn how the run ended. |
| Failed run | `workflow_run.error`, then `workflow_run.status_ended` | One failure is logged. The error event arrives first and holds the same error that the run ends with. |
| Refused start | `workflow_run.error` with `workflow_run_id` set to `null` | The `error` is recorded without a run lookup, because no run was created. |

The refused-start fixture depends on the SDK language. The missing ID is `None` in Python, `nil` in Ruby, `Optional.empty()` in Java and the empty string `""` in Go.